New hires at Kenji's agency open the model list in Claude Code and ask him which entry to choose. He keeps a sticky note that says which model the team uses for daily work and which one for hard problems, and he wishes the list itself said so.

The `modelPicker` setting does that. It chooses which models the `/model` picker lists, in an order of Kenji's choosing and with his own labels. He can put the everyday model first and give each entry the wording from his sticky note.

Unlike many Claude Code keys, `modelPicker` is limited to two places: user settings at `~/.claude/settings.json` and the managed settings that an organization deploys. A project's `.claude/settings.json` and `.claude/settings.local.json` are outside its scope. Kenji tries the layout in his user file, then asks the administrator to deploy it as managed settings.